# Walkthrough: the life of a ZDR mark in the Claude API Python SDK

A mark on a user profile tells Anthropic that a platform established an end customer's eligibility for zero data retention (ZDR). One update method and one beta, `platform-efs-attestation-2026-11-05`, handle both writing and clearing it. Replace the sample IDs with your own.

**1. Write the mark.** Name the eligibility list version you matched the customer against.

```python
client = anthropic.Anthropic()

profile = client.beta.user_profiles.update(
    "uprof_011CZkZCu8hGbp5mYRQgUmz9",
    policy_attestations={
        "efs_edc_20261119": {
            "type": "list",
            "eligibility_list_id": "elst_011CZkZEw1jJdr7oATSiWoB2",
        },
    },
    betas=["platform-efs-attestation-2026-11-05"],
)
```

**2. Handle a retired version.** If this returns `400` because Anthropic retired that `elst_` version, redo the match against the newest version and send the newest ID.

**3. Swap profiles only when you must.** The customer's profile shouldn't change, and never more than once in any 30-day period. Run step 1 on the replacement profile before its ID goes out on any request.

**4. Clear the mark.** Begin by ceasing to send the customer's requests with ZDR, because removing the mark won't stop them. Skip removal if the customer also has Enterprise Frontier Safeguards through you. Otherwise send `None`, which is `null` in the request:

```python
profile = client.beta.user_profiles.update(
    "uprof_011CZkZCu8hGbp5mYRQgUmz9",
    policy_attestations={"efs_edc_20261119": None},
    betas=["platform-efs-attestation-2026-11-05"],
)

print(profile.policy_attestations)
```

The output no longer contains `efs_edc_20261119`.